Marcus manages an engineering team and is putting together an onboarding timeline. For one recent hire, he needs the date and time that person was added to the company's Anthropic organization, and he needs to know the format so his spreadsheet script can parse it.

His team uses the Anthropic Terraform provider, currently in public beta, whose `anthropic_organization_user` data source reads information about a User. Its read-only `added_at` attribute is an RFC 3339 datetime string indicating when the User joined the Organization. The value arrives as a String, so his script should treat it as RFC 3339 text. A colleague exposes it for him by looking up the hire by email:

```hcl
data "anthropic_organization_user" "new_hire" {
  find_one_by = {
    email = var.new_hire_email
  }
}

output "joined" {
  value = data.anthropic_organization_user.new_hire.added_at
}
```